A parcel-tracking assistant depends on a courier's service that goes down now and then. During outages the tracking tool's error goes straight back to Claude, and the developer would prefer to end the exchange and show the customer a fixed outage notice.

The Claude SDK tool runner, the beta helper that executes tool functions and feeds their results to Claude, supports error interception for this case. Its helper, named `generate_tool_call_response()` or `generateToolResponse()` depending on the SDK, lets application code inspect the tool result before it returns to Claude.

With the result in hand, the code has two options when it finds an error. It can stop early, which suits the outage notice. It can also handle the error itself and let the loop carry on. Neither option requires replacing the runner with a manual loop. The helper is an SDK feature and not a Claude API parameter.